Migrating code written for scvi-tools 0.x means replacing calls on `scvi.data` with calls on the model class. Registering data no longer needs `scvi.data.register_tensor_from_anndata(...)`, since `setup_anndata` includes it. The deprecated `scvi.data.view_anndata_setup(adata)` gives way to `scvi.model.SCVI.view_anndata_setup(adata)`, and `scvi.data.setup_anndata(adata, ...)` to `scvi.model.SCVI.setup_anndata(adata, ...)`, with `adata` being the dataset. The Bio-Research plugin's `environment_setup.md` describes these as key differences among the breaking changes of the scvi-tools 1.x release.